Anthropic's webinar "Building with the Claude 5.5 Family," available on demand, teaches viewers to compare models by cost per task. One comparison it covers sets a larger model run at lower effort against a smaller model run at higher effort, since a model can be run at different effort levels. The session concerns Claude Opus 5.5 and Claude Sonnet 5.5, which Anthropic calls a faster, lower-cost complement to Opus 5.5.